**What does a Claude Code trace look like at the top level? Root span, children?**

In Claude Code's beta OpenTelemetry tracing, a user prompt that starts a turn opens a root span named `claude_code.interaction`. API calls, tool calls and hook executions are recorded as its children:

- `claude_code.llm_request` for API calls
- `claude_code.tool` for tool calls
- `claude_code.hook` for hook executions

The `claude_code.hook` span requires detailed beta tracing. There's also one case where the interaction span isn't the root: in Agent SDK and `claude -p` sessions with `TRACEPARENT` set in the environment, `claude_code.interaction` becomes a child of the caller's span.